**Q: I guessed that Bundle IDs in the Claude Tag API start with something like `bundle_`. What should my input check accept for each path parameter?**

A Bundle's ID starts with `capp_`. The Claude Tag API (beta, Claude Enterprise organizations only) gives each Bundle-related resource its own prefix, and each resource has its own path placeholder:

| Path parameter | Resource | Prefix |
| --- | --- | --- |
| `{bundle_id}` | Bundle | `capp_` |
| `{target_id}` | Bundle target | `btgt_` |
| `{credential_id}` | Bundle credential | `apc_` |
| `{domain_id}` | Domain entry | `apr_` |

Each value comes from the `id` field on the matching resource. The last two prefixes differ by one letter, so check that credentials use `apc_` and domain entries use `apr_`.